The geography values of an archived workspace sit together in one part of the response. In the example reply to `POST /v1/organizations/workspaces/{workspace_id}/archive`, the beta Archive Workspace call of the Claude API, `"us"` appears under `workspace_geo`, `"global"` under `default_inference_geo`, and `"unrestricted"` under `allowed_inference_geos`. The object that wraps all three keys is named `data_residency`.